Developers who build cloud-hosted agents on the Claude Platform, instead of automating Claude Code, may also want those agents to run on a schedule. Routines, the configure-once automations in Claude Code, cover the Claude Code case. For a developer's own agents, Anthropic's article introducing routines names a counterpart with the same run-on-a-schedule behavior: scheduled deployments in Claude Managed Agents.